**`v1beta1`, the Agent Sandbox API that GKE upgrades bring in**

`v1beta1` is the version of the Agent Sandbox add-on's API that replaces `v1alpha1` when Google Kubernetes Engine (GKE) upgrades a cluster automatically. Self-hosted Claude Managed Agents runs each session's shell and file tools in a sandbox pod on that add-on, so the sandboxes have to move to `v1beta1` as well. Two checks decide whether a migration is due: the stored versions of the add-on's custom resource definitions (CRDs) on the cluster, and the API version used by each install of the sandbox Helm chart. A `v1alpha1` result from either check means you migrate.